**Keywords Explorer tools in the Ahrefs plugin**

Keywords Explorer accounts for six of the tools that the Ahrefs plugin for Claude lists on its Claude marketplace page. Each name begins with `keywords-explorer-`:

```
keywords-explorer-overview
keywords-explorer-matching-terms
keywords-explorer-related-terms
keywords-explorer-search-suggestions
keywords-explorer-volume-by-country
keywords-explorer-volume-history
```

Going by the names, the set holds one overview tool, three tools for terms and suggestions, and two tools for volume.